**Cardinality and required fields in FHIR R4**

Cardinality is a notation such as `0..1` or `1..*` attached to a field of a FHIR resource. The `fhir-developer-skill`, a guide in Anthropic's experimental Claude for Healthcare plugin (repository anthropics/healthcare), uses it to decide what a validator may demand, under a heading marked critical: "Only validate fields with cardinality starting with "1" as required." Fields at `1..1` or `1..*` must be present, and fields at `0..1` or `0..*` may be left out.

For FHIR R4, the skill gives short lists. Patient and Medication require no fields at all. Bundle requires `type`. Condition requires only `subject`, which leaves `code` and `clinicalStatus` optional. Observation requires `status` and `code`. MedicationRequest has the longest list: `status`, `intent`, `medication[x]` and `subject`.

Encounter is the resource that the skill singles out. Its required fields are `status` and `class`. Making `subject` or `period` required is named as a common mistake, because both have cardinality 0..1. A field called `subject` is thus mandatory on Condition and MedicationRequest but optional on Encounter.

For the two fields that an Encounter does need, the skill supplies values. `Encounter.status` is one of `planned`, `arrived`, `triaged`, `in-progress`, `onleave`, `finished`, `cancelled`, `entered-in-error` or `unknown`. The common `Encounter.class` codes are `AMB` (ambulatory) for outpatient visits, `IMP` (inpatient encounter) for hospital admissions, `EMER` (emergency) for the emergency department, and `VR` (virtual) for telehealth.